**Q: We turned on the sign-in requirement for Claude in Slack. Does that completely wall off people who haven't signed in?**

Not completely. The Claude Tag toggle (**Restrict to roles with Claude Tag access** on Enterprise, **Restrict to your organization** on Team) governs who can send Claude requests, and some limits remain once it's on.

People who haven't signed in can still read Claude's replies in the channels they belong to. Their posts aren't hidden from Claude either, since Claude can read them as context. Location also stays unchecked after sign-in: Claude doesn't check where someone with a connected account sends a message from. Treat the toggle as a control on making requests, and don't count on it to hide channel content or track location.